**Q: Suppose a SaaS contract lets the vendor keep anonymized derivatives and our playbook never mentions that. What happens next in the commercial-legal review?**

The saas-msa-review skill in Anthropic's claude-for-legal repository tells Claude to ask the team. When `~/.claude/plugins/config/claude-for-legal/commercial-legal/CLAUDE.md` doesn't address a SaaS-specific term that comes up in the review, Claude says that the playbook doesn't cover the term, asks "What's your team's position?" and says it will add the answer to that file. The skill's two examples of such gaps are the "maximum acceptable auto-renewal notice window" and "whether vendor retention of anonymized derivatives is acceptable." Once the user replies, the instruction is to record the answer and proceed with the review.